**Typical order of steps for single-cell and sequencing work in Anthropic's Bio-Research plugin?**

The Bio-Research plugin describes a common workflow for each. In single-cell analysis, quality control (QC) on the scRNA-seq data comes first, and scvi-tools, the plugin's deep learning skill for single-cell omics, follows for integration, batch correction and cell type annotation. The sequencing pipeline workflow has three steps: download public data from GEO/SRA, run nf-core pipelines for RNA-seq, variant calling or ATAC-seq, and then verify the outputs.